Builds at Viktor's software company sometimes break at night, when the engineers have gone home. As the reliability lead, he wants help sorting out failures in the Slack channel where the on-call rotation coordinates, whether or not anyone is at a desk.

Anthropic uses this kind of case to show where shared connectors matter in Claude Tag (beta), its product for adding Claude to a Slack channel. A team can add Claude to an #on-call channel to help with CI triage and response. According to Anthropic's September 24, 2026 announcement, Claude can identify and help remediate issues, even after work hours, if shared connectors are set up to the runbook, monitoring tools and deployment history. Shared connectors are the ones an admin attaches to the channel. Viktor needs them because personal connectors, tied to one user's Claude account, don't run unattended.